**Every morning I scroll through Etsy trying to work out what has to go out first. What in Claude's Order Management for Etsy plugin would do that for me?**

That is the job of the `orders-to-ship` skill. It shows the open Etsy orders that still need to be shipped and puts the most urgent ones first. The list comes with ship-by dates and personalization, so both are in front of you when you plan the day. The skill in the Order Management for Etsy plugin is meant for questions like yours about what to ship today, and also for when a seller asks which orders are late, open or pending.